A backend developer wants to limit which files Claude may attach to web forms. His agent code runs on one machine and the browser runs in a container, where he planned to mount the shared folder under a different name.

He does not need to write the check from scratch. The Anthropic TypeScript SDK ships `BetaNodeFilePolicy` as a ready `filePolicy` for its beta browser toolset (`browser_toolset_20260801`). A `filePolicy` is the check that runs on `file_upload` calls.

```ts
import { BetaNodeFilePolicy } from '@anthropic-ai/sdk/helpers/beta/toolsets/node';
```

The mount plan has to change, though. `BetaNodeFilePolicy` judges paths on the machine that runs the SDK, not inside the browser's container. The upload roots, the directories that it permits uploads from, must be mounted at the same path in the container. If `uploadRoots` lists `/task/uploads`, the container's mount belongs at `/task/uploads` too.